`[SERVER_NOT_RUNNABLE]` and `[SETUP_DIR_NOEXEC]` are install errors in Claude Desktop SSH remote sessions, both worded as `Ask <host>'s administrator to let Claude's server run`. The remote host's administrator must make sure that the SSH user can run programs from `~/.claude/remote`. A home directory mounted `noexec` is among the causes. Security software on the host can also produce `[SERVER_NOT_RUNNABLE]`, while a restricted login shell can produce `[SETUP_DIR_NOEXEC]`.